**Which cancellation steps apply to a paid Claude plan?**

The place where someone first subscribed decides how they end a paid Claude plan. A person who signed up in Claude for iOS follows the iOS steps, a person who signed up in Claude for Android follows the Android steps, and a person who signed up on claude.ai or in Claude Desktop follows the web and desktop steps. This applies to Pro, Max, and Ultra subscriptions, any of which may be cancelled whenever the subscriber chooses.